Six employees at a publishing house have agreed to help their departments adopt Claude, and the operations director wonders what to hand them beyond a thank-you email. In Claude Academy's rollout playbook these volunteers are champions, and they get five things.

First comes permission to create Skills, the instructions that tell Claude how to do a specific task; the director should also consider turning on peer-to-peer Skill sharing for the pilot group. Second is a 30-minute orientation covering skills, plugins (packages of skills and connectors) and the governance model the organization uses. Third is a channel, such as a Slack channel or Teams group, where champions from different departments share what is working. Fourth is access to Anthropic's pre-built plugins to use as starting points. Fifth is recognition for what they contribute to the rollout.